Restoring an earlier setting requires knowing what it was. In zero data retention (ZDR) setup on Amazon Bedrock, the account's retention mode gets switched to `none`, and a test request to a Claude model might then return a `ValidationException` about the mode, which means putting the old value back. Record that value ahead of the switch. For the `bedrock-runtime` endpoint, the AWS CLI shows it through `get-account-data-retention`:

```bash
aws bedrock get-account-data-retention --region us-east-1
```